The night-shift supervisor thinks the rejects come from one machine, while the day shift blames a steel lot. Their plant manager wants the patterns tested.

Step 2 of the root-cause-capa skill, part of Anthropic's Claude for Manufacturing plugin, runs four checks in code. The first is SPC (statistical process control) drift on the relevant characteristic, across this run and earlier ones, against computed control limits and run rules. The second is clustering by material lot, shift, operator, machine and tool change, each reported against its base rate. The third is correlation with a maintenance event, which runs only if Step 1's time alignment verified. The fourth is recurrence, carried forward from the search made when the NCR (nonconformance record) was created.

Checks that came back clean are reported separately from checks that could not run, because those are different states.